The `steward:` block in `.claude/skills/steward/SKILL.md` lists the bots whose github.com pull requests Claude Code's PR Steward works on, and a brand-new block can take time to apply. If the block was added less than an hour ago to a repository that had none before, PR Steward may not start on bot pull requests yet. Wait up to an hour, then comment `@claude steward`.